**Q: How does Claude Desktop discover OAuth details for an MCP server I host, and what must they contain?**

It reads your server's protected-resource metadata, either from the `resource_metadata` URL in the `WWW-Authenticate` header or from `/.well-known/oauth-protected-resource`. For sign-in to a managed MCP server, make sure of two things:

* **The `resource` value matches the server.** It must be the server URL or a parent path on the same origin. Claude Desktop sends this value as the OAuth `resource` parameter.
* **Your authorization server is listed first.**

If your MCP server publishes no such metadata, Claude Desktop looks for the authorization server's metadata on the MCP server's own origin. The same checks apply when you run a gateway in front of the server.